**Blocking a directory connector nobody has requested**

No member has to have asked for a directory connector before an organization blocks it. In the beta Claude API, a block can be placed either way with Set Connector Request Block:

```
POST /v1/organizations/connector_request_blocks/{directory_connector_id}
```

To let members ask for the connector once more, the organization removes its Connector Request Block by sending `DELETE` to that same path, an operation named Delete Connector Request Block.